**Q: My understanding is that an Inkbox connection is tied to one identity and can only touch that identity's data. Is that correct?**

That is correct, according to the Inkbox listing in the Claude marketplace. An identity in Inkbox is the assistant's set of contact points: an email address, a phone number, SMS and iMessage. You choose a single identity when you connect, and everything runs against it. The listing adds that every action is scoped to that identity's own data. When the assistant reads an email thread, looks up a contact or reviews a call transcript through Inkbox, it is working with data belonging to the identity you picked.